Ninety days is the window for press releases used as news in a company profile, and M&A activity and guidance changes count as news too. The primary material comes from elsewhere: the company's filings on BamSEC or SEC EDGAR (the "Item 1. Business" and MD&A parts), its investor presentations and its own website. This division of research inputs is set by fsi-strip-profile, the strip profile skill in the investment-banking plugin of Anthropic's anthropics/financial-services repository.